**Which expiries break a Claude Enterprise MCP tunnel?**

*I'm building expiry alerts. Which tunnel credentials cause failed requests when they lapse? We might also switch to certificates that we issue ourselves, if that changes anything.*

Watch three credentials. Requests fail if any of these expires:

- The connect token, which a tunnel client uses to connect and receive requests.
- The server certificate, which identifies your proxy to Anthropic.
- The certificate authority (CA), which signs the server certificate.

Bringing your own certificates does change things. A setup token, which lets the tunnel stack's setup component add, view, and revoke CAs, isn't required in that case. The upkeep also differs from the routine for certificates that the setup component creates, so review your alerts and procedures if you switch.